**Q: Need admin rights to connect ClickFunnels to Claude, correct?**

Correct. The ClickFunnels connector's listing in the Claude marketplace gives one requirement: "A ClickFunnels account with team admin access is required to connect." Having a ClickFunnels account is therefore not enough by itself, because the account also needs team admin access. If yours has it, you can connect via OAuth, and during that step you choose exactly which workspaces Claude can access and grant read/write permissions for each category. After that, you can ask Claude to view, create and update your funnels, contacts, courses and store data.